**Q: I'm used to reviewing suggestions from coauthors one by one. Can Claude offer its rewrites that way instead of applying them all?**

In Google Docs, it can. Claude for Google Workspace, the beta sidebar extension for Docs, Sheets, and Slides, can propose text changes in a Doc as cards that you accept or reject one at a time, similar to suggestions. You get this by prompting for it. For example, you could write "Tighten this introduction, and propose each text change as a card so I can accept or reject it." Each proposal is then a separate decision, so you can keep some rewrites and discard others. The extension is available on Pro, Max, Ultra, Team, and Enterprise plans.